**Briefing: new AWS and Google Cloud providers for Claude Desktop on third-party (3P)**

On December 10, 2026, Anthropic's changelog on claude.com published an entry titled "Claude Desktop adds new AWS and Google Cloud providers." The entry is filed under the Claude product, the Desktop surface and the IT and admins department.

*What changed.* Claude Desktop gained two more choices of inference provider. The first is Claude Platform on AWS. The second is Claude Models on Google Cloud (Anthropic managed). An inference provider is the service through which Claude Desktop's model inference is routed.

*Who it applies to.* The announcement covers organizations that run Claude Desktop on third-party, abbreviated 3P. In a 3P setup, Claude Desktop sends model inference through a provider that the organization configures. The two additions are new options for that configured provider.

*Which release includes it.* Both providers are available starting in Claude Desktop version 19.9903.0. The same starting version holds for the AWS option and for the Google Cloud option.

Two conditions therefore come with the announcement. An organization needs to be running Claude Desktop on 3P, and it needs version 19.9903.0 or a later release. Anthropic's entry directs administrators to the docs for further details on the two providers.